Editing a contributor's draft, a technical writer named Dana notices that it says "you load the data" in one cell and "we call the model" in the next, and that it explains simple points in a condescending way. She wants a standard to cite in her feedback.

The cookbook-audit skill in the anthropics/claude-cookbooks repository, which audits Anthropic Cookbook notebooks, sets voice and tone guidelines. A cookbook should be educational and agency-building, meaning it helps users understand why approaches work and not just how. It should be professional but approachable, and respectful of user intelligence and time. It may use either second person ("you") or first person plural ("we"), but it must be consistent within a notebook.

Dana asks the author to pick one of the two voices, use it throughout, and cut the talking-down.